**Retrieving one version of a Plugin**

A caller may want exactly one version of a Plugin, either a particular version whose ID is known or whichever version is newest. The Claude API's organization endpoints cover both cases with one GET request, whose path extends the Plugin's `versions` path with a `{version}` segment:

```
GET /v1/organizations/plugins/{plugin_id}/versions/{version}
```

In the path, `{plugin_id}` stands for the Plugin. Retrieval by ID and retrieval of the newest version both fall under the operation named Get Plugin Version.